During a live demo of a new internal dashboard, a developer at a recipe-sharing site runs a short Claude Code session, commits a change, and hits refresh. The session count doesn't move, and someone files a caching bug.

No cache is at fault. The dashboard draws on the Claude Code Analytics API, where data typically appears within 1 hour after the user's activity completes. Responses also include only data older than 1 hour. That cutoff exists to keep pagination consistent while a client follows `next_page` cursors through the results.

For the next demo, the developer can run the session well over an hour ahead or request a past date with `starting_at`. The dashboard should also state that the latest hour is excluded. If up-to-the-minute numbers matter, consider the OpenTelemetry integration, because this API provides daily aggregated metrics only.